**Q: We revoked an old key, and the Claude Enterprise Admin API now returns 404. Shouldn't a bad key give 401?**

In this API, an unknown, expired or revoked key returns 404, and 401 means the `x-api-key` header is missing. The Claude Enterprise Admin API (public beta, Enterprise plans with usage credits enabled) maps statuses to error types as follows:

- 400 `invalid_request_error`: invalid input, an unsupported parameter value, a page cursor that doesn't match current parameters, or an unmet precondition.
- 401 `authentication_error`: missing `x-api-key` header.
- 403 `permission_error`: the key lacks the required scope, `read:spend_limits` or `write:spend_limits`.
- 404 `not_found_error`: resource not found, or the key is unknown, expired or revoked.
- 429 `rate_limit_error`: rate limit exceeded.
- 500 `api_error`: internal error.